In `provider "anthropic"`, the `organization_id` argument acts as a guard against changing the wrong Anthropic organization. Every plan made with the Anthropic Terraform provider (beta) verifies that the credentials in use belong to the organization with that ID, and it refuses to proceed when they do not.

```hcl
variable "organization_id" {
  type = string
}

provider "anthropic" {
  organization_id = var.organization_id
}
```

The value is shown on the Organization settings page of the Claude Console, and `ant auth status` prints it too.